An unattended session has no person to approve or decline a permission prompt. For that case, release 0.3.259 of the Claude Agent SDK for TypeScript introduced a way to auto-deny such prompts while leaving the auto mode permission classifier enabled. The result of a prompt under this setting is a denial, not an approval. The behavior comes from giving the `permissionPrompts` option the value `'none'`:

```ts
permissionPrompts: 'none'
```